**Questions and answers: several repositories in one Claude Managed Agents session, in Java**

*Is a session limited to one GitHub repository?*
No. One Managed Agents session can mount multiple repositories as session resources. A typical pair is `org/frontend` at `/workspace/frontend` and `org/backend` at `/workspace/backend`.

*Do the repositories share settings?*
Each repository is described separately, with a URL, a mount path and an authorization token of its own.

*Which class describes a repository?*
`BetaManagedAgentsGitHubRepositoryResourceParams` does, and its package is `com.anthropic.models.beta.sessions`. The builder methods to call are `.url(...)`, `.mountPath(...)` and `.authorizationToken(...)`.

*How is a list of repositories assembled?*
Every params object is wrapped by `SessionCreateParams.Resource.ofGitHubRepository(...)`, and `List.of(...)` gathers the wrapped values:

```java
import com.anthropic.models.beta.sessions.BetaManagedAgentsGitHubRepositoryResourceParams;
import java.util.List;

var resources = List.of(
    SessionCreateParams.Resource.ofGitHubRepository(BetaManagedAgentsGitHubRepositoryResourceParams.builder()
        .url("https://github.com/org/frontend")
        .mountPath("/workspace/frontend")
        .authorizationToken("ghp_your_github_token")
        .build()),
    SessionCreateParams.Resource.ofGitHubRepository(BetaManagedAgentsGitHubRepositoryResourceParams.builder()
        .url("https://github.com/org/backend")
        .mountPath("/workspace/backend")
        .authorizationToken("ghp_your_github_token")
        .build()));
```

*Once a session exists, how does code find its resources?*
The beta call `client.beta().sessions().resources().list(...)` takes the session ID and returns the session's resources in `data()`. For an entry that is a GitHub repository, `.asGitHubRepository().id()` yields the resource ID:

```java
var listed = client.beta().sessions().resources().list(session.id());
var repoResourceId = listed.data().get(0).asGitHubRepository().id();
```

The index `0` picks the first entry only. With two repositories on the session, the code has to select the entry for the one that it wants.